# Worked Example: Reading a Get User Profile Response

The beta Claude API endpoint `GET /v1/user_profiles/{user_profile_id}` returns a user profile, a record of an entity that a platform serves. This is a sample 200 response:

```json
{
  "id": "uprof_011CZkZCu8hGbp5mYRQgUmz9",
  "access_type": "application",
  "created_at": "2026-03-15T10:00:00Z",
  "enforcement_actions": [],
  "enforcement_status": "unrestricted",
  "external_user_details": {
    "account_status": "active",
    "country": "US",
    "email_hash": null,
    "entity_type": "business",
    "name_hash": null,
    "onboarded_at": "2024-11-02T08:15:00Z",
    "reference_id": "user_12345"
  },
  "metadata": {},
  "name": "Example User",
  "policy_attestations": {},
  "programs": {
    "cyber": {
      "requirements": null,
      "status": "active",
      "tiers": {
        "a": { "status": "inactive" },
        "b": { "status": "inactive" },
        "c": { "status": "inactive" }
      }
    },
    "efs": null
  },
  "type": "user_profile",
  "updated_at": "2026-03-15T10:00:00Z"
}
```

Start at the top level, which has twelve fields. The object labels itself with `type` set to `"user_profile"`, and `access_type` is `"application"`. No enforcement actions are listed, since `enforcement_actions` is an empty array, and `enforcement_status` is `"unrestricted"`. The `created_at` and `updated_at` timestamps are identical here. Both `metadata` and `policy_attestations` are empty objects.

Next comes `external_user_details`. It describes an entity whose `entity_type` is `"business"`, whose `country` is `"US"` and whose `account_status` is `"active"`. Its `reference_id` is `"user_12345"` and `onboarded_at` holds a timestamp. Two fields, `email_hash` and `name_hash`, are null.

Finally, `programs` has two entries. The `cyber` entry contains `requirements`, a `status` of its own, and `tiers` named `a`, `b` and `c`. Each tier has a separate `status`: here `cyber` is `"active"` while all three tiers are `"inactive"`. The `efs` entry is null.